**Can Claude make a PDF that people type into, or does it only produce flat documents?**

Claude can design and build interactive PDF forms. These are forms that people fill out directly in their PDF reader instead of printing a static document. A form built by Claude can contain text fields, drop-downs, checkboxes and clickable links, and it can run across a multi-page layout.

The work is split so that Claude handles the technical details of building the form, while you concentrate on deciding what information you need to collect. If you have a static form today, the same capability turns it into a professional, fillable one.